**What Claude Desktop's skill scanning covers: uploaded plugins and skills with Office files**

Oleg supports a finance team whose members upload their own plugins to Claude Desktop and build skills around Excel templates. He was asked two things: whether uploaded plugins get checked as skills do, and whether a skill with a spreadsheet inside can be saved at all.

Both answers depend on `skillScanningEnabled`, the managed configuration key for skill scanning, which changed in two releases.

In Claude Desktop v20.3155.1 (2026-12-24), it became possible to save a skill that contains Office files, most kinds of programs, or most archives other than .zip. Such a skill is saved with a caution, so the team's spreadsheet skills go through and show one. The wording is "most", so some programs and archives are not covered.

In v20.10192.0 (2026-12-29), the setting began to also scan plugins that people upload.